**Q: Does Anthropic train on our chats and uploaded files? We're on Claude Team, and I want to know about any catch.**

By default, no. Anthropic doesn't use conversations (both inputs and outputs), files or connected data from Claude Team or Enterprise accounts to train its models, and the two plans are alike in this.

The catch you're looking for is feedback. Clicking thumbs-up or thumbs-down on a response submits that conversation to Anthropic as feedback, and it may be used to improve Claude. Your organization controls this: Owners can turn the feedback setting on or off, so check how yours is currently set. Anthropic's Privacy Center and Commercial Terms of Service have more on training use.